**Is it risky to redo a badly worded early user message in our stored history mid-conversation? The later replies include thinking blocks.**

It can be. Thinking blocks hold Claude's reasoning from an assistant turn, and an edit your client makes to an earlier turn can invalidate the thinking blocks in every assistant turn that comes after it. Server-side context management is safer in this respect: on models with preserved thinking, it never invalidates thinking blocks. If what you really want is a smaller context, leave the stored history untouched and use context editing on the Claude API (beta header `context-management-2025-06-27`), which clears old tool results or old thinking on the server before Claude receives the prompt.